**League before and after its company-wide Claude rollout: a comparison**

Anthropic's Claude Enterprise case study on League, a North American healthcare company, reports changes across adoption, engineering, security and customer work. The table sets the earlier state beside the later one.

| Area | Before | After |
|---|---|---|
| Claude adoption | About 80% when the company-wide rollout began in March 2026 | 98% |
| Development rhythm | Two-week sprints | Micro-sprints completed in a single sitting |
| Vendor security risk assessments | Multiple weeks | 15 minutes with a Claude skill |
| Security team response times | More than 3 weeks | A few hours |
| What League shows customers, per CTO Dan Galperin | A PowerPoint or a Figma prototype | A working prototype |

Several rows need their conditions. A micro-sprint is a pod of three or four people who scope, build and land production-ready code behind a feature flag, and Galperin said League practices doing in three hours what it once called two weeks of scope. The 15-minute assessments still involve a person: 49 of the last 53 were validated as safe by Claude, and a human then signed off.

The case study's headline result is that product development cycle times were cut in half. That measure runs from idea through pull request, and it covers the four months after the Accelatron, a 48-hour company event that League held in March.

On the customer side, the case study gives two examples. One customer implementation landed two months ahead of schedule. When a health plan needed a more streamlined way to coordinate non-emergency medical transportation across tens of thousands of member requests, League designed and built a working demo agent in days.